# Code review: a status-page checker using Claude web fetch (Python SDK)

The change under review calls the Messages API through the Anthropic Python SDK to read a frequently updated page and show the answer to users unmodified.

```python
client = anthropic.Anthropic()

response = client.messages.create(
    model="claude-opus-5-6",
    max_tokens=4096,
    messages=[{"role": "user", "content": "Summarize https://example.com/status"}],
    tools=[{
        "type": "web_fetch_20250910",
        "name": "web_fetch",
        "use_cache": False,
        "allowed_domains": ["example.com"],
    }],
)
```

**1. The version is too old for `use_cache`.** Cache bypass starts at `web_fetch_20260309`, and `web_fetch_20260318` has it as well. Change the `type`. Without the bypass, the default of `true` lets the tool return cached content.

**2. Bypassing is justified here, but don't copy it everywhere.** A status page is a rapidly changing source, one of the two cases that warrant it; the other is a user explicitly asking for fresh content. Elsewhere the added latency argues for keeping the cache.

**3. The domain restriction is right.** `allowed_domains` confines fetches to the listed domains. Its counterpart, `blocked_domains`, names domains never to fetch, and the two can't be combined. If this moves to Claude Managed Agents, put these fields on the agent toolset's `web_fetch` entry.

**4. Citations are missing.** Web search always has citations on, but web fetch leaves them off until asked. Because this output goes straight to end users, it should include citations to the original source.

Suggested replacement:

```python
tools=[{
    "type": "web_fetch_20260309",
    "name": "web_fetch",
    "use_cache": False,
    "allowed_domains": ["example.com"],
    "citations": {"enabled": True},
}]
```